Richer analysis and richer charts from Claude depend on how complete the underlying program data is. A nonprofit preparing quarterly results, for example, would gather program names, a time period for each record (quarter, month or year) and the measurements that matter to its stakeholders, such as completion rates or satisfaction scores, with one column per tracked metric. That table then goes to Claude as an uploaded spreadsheet, saved in either CSV or XLSX format.